A developer who wants broad coverage of prompting, tool use, RAG (retrieval-augmented generation), agents, MCP (Model Context Protocol) and production patterns can plan for 9 hours with Claude Academy's "Building with the Claude API", which has 67 lessons and 8 quizzes. Someone who is about to make a first API call on the Claude Platform has a shorter route of 1.5 hours, 13 lessons and 1 quiz, titled "Claude Platform 101".